**Q: Which platforms let a Claude Mythos model use the SDK's browser or computer toolset, and does the version matter?**

The version matters on Amazon Bedrock. The toolsets are beta classes in the Python and TypeScript SDKs, used through the Messages API, and Claude Mythos support for them breaks down like this:

- **Claude Mythos 5.2, 5.1 and 5:** the Claude API, Claude Models on Google Cloud (Anthropic managed and Google managed) and Microsoft Foundry (hosted on Anthropic).
- **Claude Mythos 5.1 and 5 only:** Amazon Bedrock, which doesn't list Claude Mythos 5.2.
- **No Claude Mythos model:** Claude Platform on AWS and Microsoft Foundry (hosted on Azure).

A browser agent built on Claude Mythos 5.2 that moves to Bedrock would therefore need a model from Bedrock's list, such as Claude Mythos 5.1.